If fetching a deployment from a `limited` cloud sandbox starts returning 403 on or after December 14, 2026, check the key's owner. In the Claude Managed Agents beta, the staged errors do not affect reads of deployments, agents, sessions, environments, vaults or vault credentials made with the session's organization's key. The same reads get 403, as do reads of memory stores, memories and memory versions and requests to archive vaults or credentials, when they use a key from another organization.